A Ruby developer is porting a colleague's Python prototype of a marathon-training coach. The prototype shows the agent's replies as they arrive, and the developer needs the matching Ruby call.

Claude Managed Agents (beta) delivers a session's activity as a stream of events, such as `agent.message` and `session.status_idle`. The Python prototype opens it like this:

```python
with client.beta.sessions.events.stream(session.id) as stream:
    for event in stream:
        print(event.type)
```

The method name isn't the same in every SDK, so a literal translation can miss:

| Client | Call |
| --- | --- |
| Ruby | `client.beta.sessions.events.stream_events()` |
| Go | `client.Beta.Sessions.Events.StreamEvents()` |
| C# | `client.Beta.Sessions.Events.StreamStreaming()` |
| Java | `client.beta().sessions().events().streamStreaming()` |
| PHP | `$client->beta->sessions->events->streamStream()` |
| Rust | `client.beta().sessions().events().stream()` |
| CLI | `ant beta:sessions:events stream` |
| curl | `GET /v1/sessions/{session_id}/events/stream` |

The Ruby port therefore calls `stream_events()`. For a quick look at a session's events without writing code, the CLI command or the HTTP endpoint provides the stream. A `session.status_idle` event signals that the agent has nothing more to do.